**How deep a page's accessibility tree is read**

Fifteen is the default maximum tree depth when the Claude Messages API's browser toolset reads a page's accessibility tree. A call can set a different maximum with a number, as long as that number is at least 1. The setting is the `depth` field in the input of the `read_page` tool, and the example below replaces the default of 15 with the minimum:

```json
{
  "depth": 1
}
```